The built-in browser in Claude Cowork is part of the Claude Desktop app and has nothing to install. It is rolling out gradually. Cowork uses the built-in browser by default, with one exception: for people who already use the Claude in Chrome extension, Claude in Chrome stays the preferred browser for Cowork. Either option can be selected in Settings > Cowork > Preferred browser.